An operator who needs to switch modes or inject state partway through a Claude API conversation should leave the top-level `system` prompt as it is. Prompt caching matches on the request prefix, so editing that prompt invalidates what follows it. On models that support it, the instruction is instead appended to `messages`, keeping the cached prefix and operator authority. This appended `{role: "system", ...}` entry is called a mid-conversation system message.

```typescript
// TypeScript: appended after the latest user message
messages.push({
  role: "system",
  content: "Terse mode enabled - keep responses under 40 words.",
});
```